**Readiness checklist: `cma-sandboxes` on a cluster that is neither GKE nor EKS**

Use this list when hosting Claude Managed Agents (beta) sandboxes on any other Kubernetes cluster. Anthropic's `cma-sandboxes` chart and images run there too: a dispatcher polls the environment's work queue and starts one pod per session.

**Cluster**
- [ ] The Agent Sandbox controller is installed. (GKE supplies it as the Agent Sandbox add-on.)
- [ ] Nodes that run gVisor are available.
- [ ] The network plugin enforces NetworkPolicy.

**Namespace**
- [ ] It carries Restricted Pod Security Standard labels.
- [ ] A Secret contains the environment ID and the environment key.
- [ ] The dispatcher's TLS certificate exists.

**Values file**

Three settings are mandatory, and the install fails if one is absent.

```yaml
platform: generic
egress:
  clusterCIDRs:
    - 203.0.113.10/32
  cmaServer:
    public: true
```

- [ ] `platform` is `generic`; the other values, `gke` and `eks`, are for those services.
- [ ] `egress.clusterCIDRs` lists your addresses that sandboxes must not reach, such as the Kubernetes API endpoint. Private ranges are blocked by the chart already. In certain cases described in the install guide, `egress.clusterIsPrivate: true` is used in its place.
- [ ] `egress.cmaServer.public` is `true`, because the Claude API has a public address.

**Install and verify**
- [ ] Save the values as `cma-values.yaml` and run:

```bash
helm install cma \
  oci://us-docker.pkg.dev/anthropic-public-registry/sandboxes/charts/cma-sandboxes \
  --version 0.1.2 \
  --namespace cma \
  -f cma-values.yaml \
  --wait
```

- [ ] Run the preflight check afterward. The Kubernetes install guide in the `anthropics/anthropic-cli` repository on GitHub describes it, along with setup steps for each kind of cluster, upgrades and key rotation.